Whether a Datadog account is on US1, US3, US5, EU, AP1, AP2, or US1-FED, an admin connecting it to Claude Tag sees identical fields. The Datadog API key goes into "Claude's API key". The Application key, which the form doesn't demand but which reading metrics, monitors, and dashboards needs, goes into "Claude's application key". The API host of the chosen entry is already filled in, under the field called "Allowed websites".